Trying one linked organization UUID after another and getting 404 Not Found each time suggests that the trouble may sit with the parent organization and not with the IDs. A parent that lacks access to the endpoint gets that status, even when it already has Anthropic's Compliance API. The next step is to reach out to your Anthropic representative, because Get effective organization settings is enabled separately for each parent organization.